"What parts of your agent need to be deterministic" is the heading of one best practice from the Cresta team, which built Conductor, an agent builder, on the Claude Agent SDK. The advice is to harden the enterprise-critical workflows that can never go wrong and to leave the rest flexible. A warning comes with it: otherwise, the team says, "you won't end up with the interactive agentic experience you want."